Claude Code's launcher value format governs the value that names a corporate launcher, the program an organization uses to start Claude Code. That value is set in Claude Code's managed settings, either as `processWrapper` or as `CLAUDE_CODE_PROCESS_WRAPPER` in the `env` block. In Claude Desktop on 3P, with `claudeCodeProcessWrapperEnabled` set to `true`, a value that doesn't follow the format leaves Claude Desktop unable to use the launcher, and the Code session doesn't start. This holds on macOS and Linux devices and on macOS and Linux SSH hosts.